**Q: My user approved a custom tool call, and then my Python process was killed. Must they approve it all over again when the Claude Managed Agents reference loop comes back up?**

No, provided their answer was the first processed `user.tool_confirmation` event for that call. The reference custom tool loop reads the session's events and takes that event as the decision regardless of who sent it. An approval from an earlier run of your process counts, and so does one from another client.

The same rule carries a risk. A script with an API key, a Claude API access token or a self-hosted worker's cloud credentials can approve its own call this way, so those must stay out of its reach. Note also that a tool already running at the kill runs again.